A saved Terraform plan captures the value of each non-ephemeral variable. A secret passed through an ordinary variable into one of the Anthropic Terraform provider's write-only arguments (the ones ending in `_wo`, such as `headers_wo`) would therefore be recorded in that plan. To keep the value out, add this line to the declaration of each variable that feeds such an argument:

```hcl
ephemeral = true
```